**Q: My understanding is that the Drafts plugin in the Claude marketplace only lets an assistant read my notes. Is that right?**

A: No, it does more than read. The Drafts plugin is a Model Context Protocol (MCP) server for the Drafts app on macOS, and its listing describes its scope this way: "Manage drafts, workspaces, tags, and run actions programmatically." An AI assistant connected to it can therefore manage three kinds of things in the app (drafts, workspaces and tags) and can also run the app's actions. The tool list shows the same range, since it includes `drafts_create_draft`, `drafts_update_draft`, `drafts_add_tags` and `drafts_run_action` alongside retrieval tools such as `drafts_get_draft`. The server does this work through AppleScript.